**Remote sessions and plan mode from the Claude Code prompt**

Subscribers to claude.ai who want to resume and configure remote sessions in Claude Code have two slash commands for the purpose, `/teleport` and `/remote-env`. Enabling plan mode straight from the prompt takes a separate shortcut, the `/plan` command. Anthropic shipped all three commands in Claude Code version 2.1.0.